# Troubleshooting: Claude Is Told a Subagent Was Cancelled

**Product:** Claude Code

**Symptom:** Claude tries to continue a stopped subagent with the `SendMessage` tool. The message is refused, and Claude learns that the agent was cancelled.

**Cause:** You stopped the subagent yourself, either by pressing `x` in `/tasks` or through a `stop_task` request from the Agent SDK. Claude Code does not auto-resume a subagent that the user stopped.

Who ended the run decides the outcome:

- **The subagent completed.** A `SendMessage` from Claude can resume it in the background, with no new `Agent` invocation.
- **Claude stopped it with the `TaskStop` tool.** The same background resume is available, but only after the stopped run has exited.
- **You stopped it.** Claude's message is refused.

**Fix:** Look for the subagent's row in the subagent panel below the prompt input. As long as the row is still there, open the subagent's transcript and type into it, which resumes the agent. From then on, a message from Claude can auto-resume it again.

**What you will see next:** A resume begins a new run under the existing agent ID. A subagent that had finished or failed therefore shows as running again, both in the task list and in the Agent SDK's task events.

**A related stall:** If the resumed subagent waits on a permission prompt, a message from Claude or any other agent will not clear it, because agent messages don't count as your approval. The subagent does accept messages from the agent that launched it as ordinary task direction, including course corrections partway through, but it acts on them only within its own permission settings.